The "System context" heading of the refined `THREAT_MODEL.md` absorbed the application owner's answers in the sample run of the Claude Cookbook vulnerability detection agent (April 22, 2026; Python Claude Agent SDK with `claude-opus-4-7`). It described `canary`, the demo C command-line tool, as not network-facing. It called the input file fully attacker-controlled and stated that the process runs as the invoking user with no sandboxing. From this it concluded that any memory-safety bug yielding control flow yields code execution in that user's security context.